**Faster on paper for reasons unrelated to the model**

An eval shows variant A beating variant B on speed and cost through the Claude API. Two questions should come before believing it. Did A read a materially larger share of its tokens from the prompt cache? If so, A may have run warm while B ran cold, and run order explains part of the gap. Does the latency figure include retries? In that case B may only have met more transient errors. Both are rig effects, products of the eval setup, that metrics hygiene is meant to catch.